A junior analyst at an asset management firm does much of her drafting in Claude. Her team relies on MSCI, and she wants to know whether that company offers anything she can attach to Claude and where she would find it.

The product she is looking for is the MSCI Connector, which has a listing in the Claude marketplace at claude.com/marketplace/plugins/msci. The listing carries the tagline "Data you can build on" and has an "Add to Claude" link, which opens in a new tab. She goes to that address and selects "Add to Claude" to add the connector. On the same page, MSCI describes the connector as giving entitlement-based access to its proprietary data and analytics, and the connector's tools are listed by name.